**I've built real-time apps before, but not on Zoom. In an immersive layout, what runs on the host's side and what runs on each participant's side?**

Both sides run the same drawing calls, and they differ in who originates the layout. This architecture is described in the Immersive Experiences guide in the Zoom plugin, a partner-built Claude plugin in Anthropic's knowledge-work-plugins repository, for custom layouts made with the Zoom Layers API. The host controls the layout from a UI panel, and participants receive it via Socket.io or a backend. Host and participants each call runRenderingContext(). Each then calls drawParticipant() once per participant, at the same positions, and calls drawImage() with the same background.